**Architecture discussion: one company, a desktop client and a chatbot**

A team wants Sign in with Claude (beta) in both of its products.

**The chatbot is ruled out.** A callback can't reach the device that started a chatbot sign-in, so none should begin there. Workarounds fail too: a web page that identifies the chatbot's user from a token in its URL, or from a code that the bot displays, relies on something forwardable. No app may accept a pasted callback URL or code either.

**The desktop client has two routes.**

*Route A: the app runs the flow.* It generates and keeps `state`, `nonce` and the code verifier, opens the authorization URL in a browser, takes the callback, and checks `state` and `iss`. The remaining work is the code exchange, ID token validation and account linking. A public client does it locally. A confidential client sends four items to its back end (code, code verifier, `nonce`, redirect URI) and gets a session back in the response body, not as a cookie. It also starts with its values in the URL. A pushed authorization request, which keeps values out of the browser, needs a client assertion that the app doesn't hold.

*Route B: the app opens the company's login page.* That page must serve as the app's OAuth server as RFC 8252 describes. The app sends a `state` and code challenge of its own. The page returns only a single-use code, and only through a redirect to a registered URI that the app receives on the device. The URI must match exactly, apart from a local URI's port. Should an HTTPS URI open in a browser, its server drops the code and redirects to an error page. The app then checks `state` and redeems the code with its verifier.